At a remote quarry, a Python tool turns shift notes into reports with Claude. For site trials it has to talk to a test server on port 8083, and the site network reaches that server only by way of a proxy. The developer is unsure which setting goes where.

One constructor call in the Anthropic Python SDK covers both. The server address is `base_url`, an argument of `Anthropic`. The proxy URL is `proxy`, an argument of `DefaultHttpxClient`, and that object is passed as `http_client`:

```python
from anthropic import Anthropic, DefaultHttpxClient

client = Anthropic(
    base_url="http://my.test.server.example.com:8083",
    http_client=DefaultHttpxClient(proxy="http://my.test.proxy.example.com"),
)
```

`DefaultHttpxClient` is used instead of a raw `httpx2.Client` because it keeps the SDK's default timeouts and connection limits, and a client from the `httpx` package is never acceptable. The address can also come from the `ANTHROPIC_BASE_URL` environment variable.